**I'm new to this. My Claude chatbot works when I run `streamlit run app.py`. Is that what I deploy for live customer support?**

Not on its own. Streamlit is a Python framework, and Python functions called inside a Streamlit environment work for test deploying your chatbot. Deploying Claude as a real-time support chatbot requires an API service. You can approach that in two parts. First, create an API wrapper around your code, for example by using Flask or FastAPI to turn it into an HTTP service that accepts the user's input and returns the Assistant response. Second, build a web interface, meaning a user-friendly web UI through which customers interact with the Claude-powered agent.